**The cost-plausibility screen and the frontier Claude tier**

The cost-plausibility screen is the per-workload test that settles whether the frontier Claude tier, the one above the default top row where such a tier exists, counts as a cost candidate. In a model × effort staircase walk (a stepwise search over model tiers as rows and effort levels as columns), that tier starts outside the grid as an extension. Its job there is to probe quality. It sits there because it has repeatedly priced above the top row's medium-effort cell, but that history is only a default, and the screen makes the actual decision.